A small team runs a math homework helper on Claude Haiku 4.5. They would like the model to decide for itself how much to deliberate on each question, since picking one fixed allowance for easy and hard problems alike feels clumsy.

What they want is adaptive thinking, `thinking: {type: "adaptive"}`, in which Claude determines when and how much to think. Claude 4.5 and earlier models don't offer it. The only kind they support is extended thinking, where the developer sets the budget:

```text
thinking: {type: "enabled", budget_tokens: N}
```

Getting adaptive thinking means migrating to a more recent model; Claude 4.6 and later models support it. Until that migration happens, the team should leave the extended thinking setting in place on Claude Haiku 4.5. On a Claude 4.7 or later model, `budget_tokens` must go, because the Claude API answers it with a 400 error.